The common lifecycle pattern in `build-zoom-phone-integration`, the Zoom Phone skill of the partner-built Zoom plugin in Anthropic's knowledge-work-plugins repository, has seven steps:

1. Provision account prerequisites (Zoom Phone license, admin setup, SMS readiness).
2. Create an OAuth app and scopes in Marketplace.
3. Choose the integration surface.
4. Capture real-time events through Smart Embed events and/or webhooks.
5. Persist call identifiers and correlate records.
6. Apply migration-safe data mapping.
7. Harden security.